**Question:** My worker reads several local session transcripts in parallel and shares one `page` variable between them. The token is intact, yet the Claude Compliance API rejects it. Why?

**Answer:** An intact token can still be the wrong one. On `GET /v1/compliance/apps/sessions/local/{session_id}/messages`, which returns messages for a session that ran on a user's machine, every `page` cursor is bound to two things: the session that it was issued for and the `order` (sort order) of that request. Send it with another session or another `order`, and you get a 400 `invalid_request_error` that reads `The page parameter is not a valid cursor for this request.` Track a separate cursor for each session, and keep `order` the same for every request that uses it.